`spend_covers` is a column in every CSV file from the Claude for Government tenant **Analytics** page (in beta, in the tenant admin portal) except **This table**. It says which requests `estimated_spend_usd_before_discounts` covers:

* `all_requests`: all of the line's requests.
* `self_managed_only`: the requests on self-managed tiers, not those counted in `anthropic_managed_tier_requests`.
* `none_all_anthropic_managed`: none, because all of the line's requests ran on Anthropic-managed tiers. The amount is empty.
* `no_usage`: the line has no requests.